`git fetch --unshallow origin` was, before Claude Code v2.1.221, the suggestion in the ultrareview `Could not find merge-base` hint for every base branch that Claude Code had fetched from origin. On a complete clone that command fails:

```text
fatal: --unshallow on a complete repository does not make sense
```

From v2.1.221, the hint for a fetched base branch suggests the command when Claude Code can't tell whether the clone is shallow. Otherwise it says the branch shares no history with HEAD.